**Does anything happen between my requests?**

*New to server tools on the Claude API. If Claude's reply includes a web fetch call with no result, is Anthropic fetching in the background, and do I poll for it?*

The pending call runs when your next request arrives, at its start. That holds for both ways a response can leave a `server_tool_use` block unfinished:

- `stop_reason` is `pause_turn`: the server-side loop paused, and you re-send the assistant content as-is.
- `stop_reason` is `tool_use`: Claude also called a client tool that your code runs, and you send the response back with a user message of `tool_result` blocks.

The continuation differs, while the timing is identical. In both cases keep the same tools defined in the request, because the API returns an error if the waiting server tool is missing.